A single eval run of one model × effort cell (a Claude model paired with one effort setting) works as pass/fail evidence in an eval-driven cost-reduction walk. It can show whether the cell clears the quality floor. It cannot rank that cell against its neighbors, because sampling alone can move one pass by several points. In a recorded example on a small eval set, the swing was about 8 points, and scores varied by ±6 across repeats.